Open dynamic workflow runs survive an interrupt sent when a Claude Managed Agents session is at its budget cap. The budget paused those runs beforehand, so a `user.interrupt` event at that point ends none of them. A client can follow each affected run through a pair of events. The pause is marked by `workflow_run.status_idle`, and the later return to work is marked by `workflow_run.status_running`.